**When a saved Claude Tag workspace identifier starts returning 404**

If a Slack workspace was removed from Claude Tag and then set up again, an identifier saved earlier keeps returning 404, because the workspace now has a different one. The fix is to query List Slack Workspaces in the beta Claude API with the workspace's Slack identifier and read the new value. Short of removal the value is stable: while the workspace remains set up, neither it nor the setup time in `created_at` changes, whichever route was used for setup. That identifier, prefixed `slws_`, is the workspace object's `id` field.